**So I uploaded a signed lease to the Claude API as a PDF, citations enabled, and Claude answers my questions fine, but there's not a single citation. It's a scan of the paper copy, if that matters. What am I missing?**

The scan is the reason. Claude can cite only text in a document, and a scanned PDF with no text in it gives Claude nothing to quote. Enabling citations with `"citations": {"enabled": True}` on the document block doesn't change that.

Claude can still answer questions about images and scanned documents, which is why you're getting responses. The same happens with a scanned warranty. Those answers simply come without quotes, so there is no cited text to check Claude's words against.